**Q: I'd rather not juggle a prompt file plus a folder of grader files. I was told every plugin eval case must have a `prompt.md`. Is a single file possible?**

It is. A directory counts as a Claude Code plugin eval case when it holds either `prompt.md` or `case.yaml`, so `claude plugin eval` (v2.1.269 or later) accepts a whole case in `case.yaml`. Put the prompt in `execution.prompt` and list the pass/fail checks under `graders`. Each entry needs a `name` plus the keys that a `graders/*.md` file would carry in its frontmatter. For an `llm` grader, which has a judge model vote on a rubric, write the rubric in `criteria`.

```yaml
schema_version: "1.1"
name: explain-config
execution:
  prompt: Explain what this plugin's lint skill checks.
graders:
  - name: lists-checks
    type: llm
    criteria: The reply lists the checks the skill performs.
```